**Exercise with solution: planning latency experiments for a contract-drafting agent**

**Scenario.** An agent on the Claude API drafts contracts over several calls. The project has an eval, a test suite that shows whether quality held. The developer uses `/claude-api latency-optimize`, the subcommand for reducing time per completed task.

1. She writes: "Try caching and a smaller model; I care about p90 time to finish." What is in scope, and when would anything else be raised?
2. She adds: "It has to be under 10 s." What must be checked first, and who decides when to stop?
3. She leaves for the evening with a small budget. What can the run deliver? What if the eval did not exist?

**Solution**

1. Her two ideas are the scope, tried with her metric, her percentile and her numbers. A different lever is raised once, after hers, and only if the time lies where caching and a smaller model can't reach, or if an idea of hers costs money and changes with no added cost move the same term of the task time.
2. The timing data must be able to show a p90, the wait that 90 percent of tasks stay within. Work begins with the changes that move that figure, and each result is reported as meeting the target or not. After one meets it, going further is her choice.
3. With the eval, the run is a measured search trimmed to the budget. A small budget buys directions with rough sizes, and the report says that. Without an eval, the money goes to timing the changes most likely to matter and to the cheapest quality check available, such as old and new outputs side by side on real inputs. Every result is then a direction labeled "quality not checked", never a win.